**Q: I'd like to use Claude for discovery review regularly. Is there any material I should handle differently before uploading?**

Yes, in cases that involve truly confidential information, such as trade secrets or highly sensitive personal data. There are two options to consider. One is to redact the sensitive details before uploading the discovery documents to Claude. The other is to use Claude only for the non-sensitive portions of discovery and leave the sensitive portions out of the upload. With either option, Claude builds chronologies and identifies patterns from the material that you do provide. Anthropic's privacy policy is the place to learn more.